Knowing that an agreement was rated YELLOW is not enough for a paralegal who must tell the attorney exactly which clauses caused it. In the Legal plugin of Anthropic's knowledge-work-plugins repository, the `/triage-nda` skill's NDA Triage Report template supplies that detail below its header. A Screening Results table marks each criterion, such as Mutual Obligations, Definition Scope, Term and Standard Carveouts, as PASS, FLAG or FAIL, with notes. Issues Found follows, with one block per issue:

```
### [Issue 1 -- YELLOW/RED]
**What**: [description]
**Risk**: [what could go wrong]
**Suggested Fix**: [specific language or approach]
```

YELLOW calls for counsel review and RED for full legal review. The report then gives a Recommendation, which is a specific next step: approve, send for review with specific notes, or reject/counter. It ends with numbered Next Steps, so the paralegal has action items to pass on.